Three people at a veterinary booking service are supposed to handle security sign-offs for the company's Claude organization. The CTO wants to hear about it when anyone else touches one.

Security posture attestation changes reach the Compliance API Activity Feed, and a security information and event management (SIEM) rule can compare each actor with an allowlist. The team keeps the three `user_id` values in the SIEM as its own list, `allowed_user_ids`, and adapts this pseudocode:

```sql
type == "org_security_control_attestation_updated"
AND actor.type != "system_actor"
AND NOT (actor.type == "user_actor" AND actor.user_id IN allowed_user_ids)
```

It alerts when an attestation is recorded, changed, saved again, or cleared by someone off the list. Any actor other than a listed `user_actor` or a `system_actor` fires it, so an actor of some other type raises an alert too.